**Q: The Managed Agents event telling me a phase began has an ID but no readable title. Where do I find the phase's name?**

Look it up on the run's creation event. In the Claude Managed Agents API (beta), `workflow_run.phase_started` marks the moment a workflow run's plan, the program the agent wrote, entered a phase. It carries `id`, `processed_at`, `workflow_run_id` and `workflow_run_phase_id`. That last value matches an `id` in the `phases` array on the run's `workflow_run.created` event, where each phase also has its `name` and `description`. The created event comes before the run's other events, so you can store its `phases` by `workflow_run_id` and resolve names as phases start.